The Claude Code champion role is the part an engineer plays in helping a team adopt Claude Code. Three behaviors make it up, and each reinforces the others: sharing what you discover, being the person people ask, and growing the circle of active users. A champion is meant to be a multiplier for the team, layered on work that is already happening. The role is not a help desk, and it should not turn into an additional support responsibility.